**Q: `messages.create(..., stream=True)` vs `messages.stream(...)` in Claude's Python library: any real difference?**

Yes, they differ in what the Anthropic Python SDK keeps for you. `client.messages.create(..., stream=True)` only returns an iterable of the stream's events. It never builds up a final message object, and for that reason it uses less memory. `client.messages.stream(...)` is a context manager with helpers, including accumulation and SDK-specific events, and it gives access to the accumulated text and the final message.

Pick `create` with `stream=True` when you handle each event yourself and want lower memory use. Pick `client.messages.stream(...)` when you need the accumulated text or the finished message.